**Six steps from raw results to a coherent answer**

Turning raw search results from every connected tool into one coherent, attributed answer takes six ordered steps. Deduplicate comes first, followed by Cluster and then Rank; Assess confidence is fourth, Synthesize fifth, and Format last. Anthropic lays out this sequence as the synthesis workflow of knowledge-synthesis, a skill in the enterprise-search plugin within its knowledge-work-plugins repository on GitHub.